**My code-review eval finds fewer bugs after moving to Claude Sonnet 5. Did the model get worse?**

*We swapped the model, kept everything else, and recall dropped. Regression?*

Probably not. If your harness, meaning the prompts and pipeline around the model, was tuned for an earlier model, lower recall can appear at first on Claude Sonnet 5. The likely cause is the harness and not lost capability. Recall is the share of real bugs that get reported, and precision is the share of reports that are real bugs. On Claude Sonnet 5 precision typically goes up, while the recall you measure can go down even though the model's underlying ability to find bugs has improved. Look at your review prompt first, especially wording that tells the model to hold findings back.